**Q: I'm new to this and a bit nervous. What stops Claude from wiping out a farm record in AGRI without checking with me?**

The agri-mcp.tcit.cl connector, which links Claude to the AGRI cloud farm-management platform, labels its tools by risk. According to its Claude marketplace listing, read tools are marked read-only and delete tools are marked destructive. The stated purpose of these markings is "so Claude asks before making irreversible changes." A tool such as `agri_delete_harvest_tags` is one of the delete tools, so it carries the destructive marking. Separately, every action runs with the permissions of the connected AGRI user and is scoped to that user's tenant.